**Q: Someone told me I need a seat with Claude Code to send Claude a direct message in Claude Tag. I'm on an Enterprise Standard seat. Am I out of luck?**

That requirement was dropped. The Claude Code 2.1.285 release of September 29, 2026, added Claude Tag direct messages with Claude for members on an Enterprise plan who hold a Standard seat or a Usage-Based Chat seat, and a seat that includes Claude Code was no longer required.

One condition came with the change: those members also had to have Cowork. An Enterprise Standard seat together with Cowork qualified, and so did an Enterprise Usage-Based Chat seat together with Cowork. Check whether you have Cowork, since your seat type is one of the two covered.